**Reading an inactive status after an outage**

After a weekend outage of his webhook endpoint, Oluwaseun refreshes an MCP event subscription and sees `"active": false` in the response. He assumes that delivery is still off and starts writing code to replace the subscription.

He can stop. In the MCP Events extension (SEP-3415, 2026-10-05), `active` belongs to the optional `deliveryStatus` object that an `events/subscribe` refresh may return, and it says whether the server is currently delivering webhook events. A value of `false` means that the server had suspended retries after repeated failures and that the refresh returning this status has just reactivated delivery. The server then resumes retrying pending events.

The useful step is to check `lastError` and `failedSince` in the same object and confirm that the endpoint is healthy again. A client that never refreshes loses the subscription when its TTL expires.